**Negative overdue totals and failed customer searches in QuickBooks**

Negative overdue totals in an Intuit QuickBooks payables aging report come from a summary tool that nets vendor credits into its buckets, says Anthropic's small-business plugin. The workaround is to pull the detail through `qbo_accounting_get_ap_aging_detail` without setting `transaction_type` and then bucket those rows, in place of relying on `qbo_accounting_get_ap_aging_summary`. A separate pitfall affects looking up a customer: passing `query` is the wrong shape, and `customer_name` is the parameter that works with `qbo_contact_search_customer`.